The space above the message box in Cowork, Chat and Code can display a session's estimated cost in third-party (3P) deployments of Claude Desktop. Before v4.16336.0, released on 2026-11-03, the estimate appeared only on the Usage page. A configured `sessionStatusLine` takes priority, so its program's line occupies that place rather than the cost. The setting that must be on for the estimate is `inferenceModelPricingEnabled`.